Document first, prompt second is the layout of a C# user message that refers to a Claude Files API upload. Both blocks share the `List<ContentBlockParam>` assigned to the `Content` of a `UserMessageParam`. The prompt travels in a `TextBlockParam`. The file, in Anthropic C# SDK 12.41.0 or later with no beta header, travels in a `DocumentBlockParam` whose `Source` is a `FileDocumentSource` with `FileID` set to the upload's `ID`. Here `uploaded` is the `FileMetadata` from `client.Files.Upload`.

```csharp
var blocks = new List<ContentBlockParam>
{
    new DocumentBlockParam
    {
        Source = new FileDocumentSource { FileID = uploaded.ID },
    },
    new TextBlockParam { Text = "Summarize this document." },
};

var turn = new UserMessageParam { Content = blocks };
```